**My understanding is that the self-hosted Claude Managed Agents server pushes jobs into one shared sandbox that all sessions use. Correct?**

Both halves of that are off. On Kubernetes, work is pulled: a component called the dispatcher polls the server for work. Sessions don't share a sandbox either, because the dispatcher gives each session a sandbox pod of its own. Inside that pod, a worker runs the agent's shell and file tools.

The dispatcher and the sandbox pods come from the `cma-sandboxes` Helm chart and run in the namespace `cma`. The servers that the dispatcher polls belong to the other chart in the release archive, `cma-server`, and run in the namespace `cma-server`.